After a podcast network moved its team-activity exporter from the Anthropic SDK to a plain HTTP client with a retry plugin, some failing calls began repeating until the plugin gave up. The plugin's rule is simple: resend on any 5xx status.

The move dropped a behavior that the SDK supplied. When a Compliance API failure is deterministic, the 500 response carries the header `x-should-retry: false`, and the Anthropic SDK honors that header automatically. A generic retry library that fires on every 5xx has to be told about it. The developer should add a condition that suppresses the retry when `x-should-retry` is `false`, because such a request fails identically on every attempt. Other 500s, the ones without that header, are transient and still deserve a retry with exponential backoff from 1 second up to 60 seconds.